The postmortem template in the incident-response skill of Anthropic's Engineering plugin begins with this header:

```markdown
## Postmortem: [Incident Title]
**Date:** [Date] | **Duration:** [X hours] | **Severity:** SEV[X]
**Authors:** [Names] | **Status:** Draft
```

Nine sections follow in order: Summary (2-3 sentences in plain language), Impact (users affected, duration of impact, and business impact if quantifiable), a Timeline in UTC, Root Cause, 5 Whys, What Went Well, What Went Poorly, Action Items, and Lessons Learned.